A mobile game studio's GitHub Actions job gets its GitHub login token in the first step, compiles for twenty minutes, and only then asks Claude to draft release notes. By that point the token from the first step has expired. In Workload Identity Federation (WIF), the workflow exchanges a GitHub-issued OIDC identity token for an Anthropic access token, and each GitHub token expires roughly 5 minutes after issuance.

The token-request endpoint lasts longer. `ACTIONS_ID_TOKEN_REQUEST_URL` stays valid for the entire job, so a fresh token can be fetched at any point. The studio moves the fetch to just before the Claude API call:

```yaml
- name: Fetch GitHub OIDC token
  run: |
    curl -sS -H "Authorization: Bearer $ACTIONS_ID_TOKEN_REQUEST_TOKEN" \
      "$ACTIONS_ID_TOKEN_REQUEST_URL&audience=https://api.anthropic.com" \
      | jq -r .value > "$ANTHROPIC_IDENTITY_TOKEN_FILE"
```

The job needs the `id-token: write` permission for GitHub to issue the token.